**I turned on thinking block clearing to free up context. How much of my prompt cache do I lose when a block goes away?**

On the Claude API, when a thinking block is cleared, or dropped for a reason such as a model switch or a history edit, the cached tools and system prompt are kept. Messages miss the cache from that block onward, so the block's position determines the loss: the earlier it sits in the conversation, the more messages miss. Interleaved thinking deserves extra attention. It places thinking blocks between tool calls, so a strip or a drop can invalidate more of the cache in a tool-heavy conversation.